**Claude Desktop popped up "Password or code not accepted" on my SSH connection. Do I have to delete the connection and set it up from scratch?**

No, just sign in again. In Claude Desktop, `Password or code not accepted` means that the remote machine refused your SSH login. `Sign in to <host> again`, where `<host>` is your machine's name, means the same thing and has the same fix.

If the machine still refuses the login after that, bring in its administrator. Send them your username, the output of an `ssh -v` test run in a terminal on your computer, and the fingerprint of any key that you sign in with.